A recycling plant's Go tool has Claude classify contamination reports. The code selects a saved login by name, but with Go SDK v1 any leftover `ANTHROPIC_API_KEY` on the host took over, so the launcher script unset it first.

```go
client := anthropic.NewClient(option.WithProfile("work"))
```

In v1, `ANTHROPIC_API_KEY` and `ANTHROPIC_AUTH_TOKEN` won over `option.WithConfig`, `option.WithProfile` and `option.WithFederationTokenProvider`. Go SDK v2 ends that override. A single credential option passed to `anthropic.NewClient` is used as it is, and no other credential is read from the environment or from a profile on disk.

The launcher can stop unsetting the variable. Check for the opposite habit as well: a host that exported a key on purpose to override the profile now gets the `work` profile. Passing two credential options makes every request fail.